**Could an agent guess an address and fetch it?**

*Long-time scraper author here. With most HTTP helpers, any string is a valid target. Does the fetch tool in Claude Managed Agents behave that way, and how does it differ from search?*

It is narrower. In Claude Managed Agents (beta), `web_fetch` opens a URL only if that URL has already appeared in the session. An address that has not appeared there will not be opened. This rule is what `web_fetch` adds on top of the limits it has in common with `web_search`.

The common limits are each tool's own domain list and your organization's web search and web fetch settings in the Claude Console. When the session runs in a cloud environment with `limited` networking, that environment's allowed hosts restrict both tools as well.